Amara has two days to show that an agent can apply her company's returns rulebook, and cost tuning can wait until it works. She needs the simplest way to put the rules in front of Claude.

The starting point in the Claude Cookbook's Cost Optimization example for the Claude API is to embed the full manual inline in the system prompt. The role and instructions come first, and the manual follows between two delimiter lines that mark where it begins and ends. In Python, with the instructions shortened:

```python
SYSTEM_PROMPT = (
    "You are a Senior Adjuster in Acme Insurance's auto claims unit. "
    "Adjudicate strictly per the manual.\n\n"
    "=== UNDERWRITING MANUAL ===\n"
    f"{POLICY_MANUAL}\n"
    "=== END MANUAL ==="
)
```

`POLICY_MANUAL` holds the manual's text. This layout is the example's unoptimized state: its manual is about 12K tokens, most of the 13,027 tokens measured for the system prompt and tools together.